"Make the change" is the first step of the no-gap Docker Compose procedure for a Claude Enterprise MCP tunnel, the procedure that starts a second Compose project before stopping the first. In this step you edit the files in `config/`, unless you have already done so. New images follow another route. A change of that kind begins at the "Upgrade to a new release" procedure, which sets the images and then sends you to the no-gap steps.